Swagger Contract Testing, a plugin in the Claude marketplace, includes six agents: bdct-tester, pact-coverage, pact-generator, pact-implementor, pact-maintainer and pact-reviewer. The first, bdct-tester, drives Bi-Directional Contract Testing (BDCT). The other five deal with Pact: running consumer coverage, generating tests, building a new client library, maintaining the Pact ecosystem, and reviewing test and verification code.